An algebra teacher's department asks every plan to name the mathematical habits that the lesson develops alongside the content. She wants to know how many her generated plan will include and where they come from.

These are SMPs, short for standards for mathematical practice. The `k12-lesson-plan-creation` skill in the GitHub repository anthropics/k12-teacher-skills has Claude choose 2–3 of them for a math lesson. They come from training knowledge, and the skill says that no call to the Learning Commons Knowledge Graph is needed for this step.

This sets SMPs apart from the other five steps of the skill's mathematics sequence, where the standard, prerequisite, learning components, misconceptions and lesson materials each involve Knowledge Graph calls. The skill lists `list_standards_for_mathematical_practice` among the available tools, but the SMP step doesn't require it.